An IT administrator at an architecture studio keeps an inventory of add-ons that staff use with Claude. For each one he records how many actions it offers and which areas they touch. A designer has just asked for the meeting add-on from Wispr Flow.

The Wispr Flow integration for Claude exposes 16 tools, the named operations shown on its Claude marketplace listing. Their names fall into five areas. Six concern meetings, such as `search_meetings`. Four concern tasks, such as `add_task`. Three deal with calendar events and links, such as `get_calendar_event`. Two handle scratchpad notes, such as `get_scratchpad_note`. The last one, `get_account_info`, covers account information.

His inventory entry reads: Wispr Flow, 16 tools, covering meetings, calendar events, tasks, scratchpad notes and account information.